**`depth` in `anthropic_beta_bedrock_memories`**

`depth` is an optional number on the Anthropic Terraform provider's `anthropic_beta_bedrock_memories` data source, which lists memories in a memory store. It sets how far below `path_prefix`, the path filter, the listing goes. The default, `0`, lists every memory below the prefix. A value of `1` lists only the direct children, and deeper memories are then grouped into items of type `memory_prefix`.

```hcl
data "anthropic_beta_bedrock_memories" "example" {
  memory_store_id = "memstore_..."
  path_prefix     = "/notes/"
  depth           = 1
}
```